# How to check whether a Claude Code cloud session can build your repository

Use these steps before handing a multi-language repository to a Claude Code cloud session, which is available on Pro, Max, Ultra, and Team plans and with Enterprise seats that include Claude Code.

**1. Match your languages to what is installed.** Python and Node.js are there, and so are OpenJDK 21 (Maven, Gradle), PHP 8.3 (Composer), Ruby 3.1 through 3.3 (gem, bundler, rbenv), Go with modules, Rust (rustc, cargo), and the C/C++ tools GCC, Clang, cmake, ninja, and conan.

**2. Get the version report.** Write a prompt such as "run `check-tools`". The name refers to a shell command on the session's virtual machine, so it isn't typed with a `/`, and Claude runs it for you. It prints versions for most pre-installed tools.

**3. Fill in what the report omits.** Ruby, PHP, bun, PostgreSQL, and Redis are among the tools it doesn't report. Have Claude run each tool's own version command:

```bash
psql --version
```

**4. Locate the browser if your tests need one.** Chrome for Testing lives at `/usr/bin/google-chrome`, and `CHROME_PATH` holds that path.

**5. Install anything missing with a setup script.** A setup script belongs to the cloud environment and runs before Claude starts working. The .NET SDK is one toolchain that needs it. A package registry's presence on the default network allowlist doesn't mean that its toolchain is installed.

**6. Run the tests.** Ask in plain words, for example "fix the failing tests in `tests/`". Runners that ship with the pre-installed toolchains, such as pytest and cargo test, need no extra setup.